**Decision guide: where will your Claude call run?**

Before writing any Anthropic TypeScript SDK (`@anthropic-ai/sdk`) code for a web project, settle which machine executes the request. Three cases cover most projects.

**Case 1: a page that other people open.** Send the request from your own back end, and let the page talk to that back end. The size of the audience doesn't change the answer. A tool for six coworkers ships its JavaScript to six browsers, and each person who loads it can copy a credential out of the code and use it for anything that credential permits.

**Case 2: a page that you develop or debug on your own computer.** Here the SDK can run in the browser, but only after you opt in, since browser support is disabled by default:

```typescript
const client = new Anthropic({
  apiKey: devKey, // your short-lived development key
  dangerouslyAllowBrowser: true
});
```

Choose the key carefully. It should be a Developer API key scoped to one workspace, that workspace should hold no production data, and you should set a short expiration when you create the key.

**Case 3: local development where settings block browsers.** The client option only lifts the SDK's own default. Some organization and workspace settings still reject requests that come from a browser, and zero data retention (ZDR) is one of them. The request fails with a 401 error although `dangerouslyAllowBrowser` is `true`. If such a setting applies to you, make the call from back-end code as in Case 1.

| Situation | Where the SDK runs |
|---|---|
| Public or internal page | Your back end |
| Your own computer, no blocking setting | Browser, with the opt-in and a limited key |
| ZDR or a similar setting applies | Your back end |